A team that deploys one Resumable Messages (beta) integration to two clouds may meet nearly the same restrictions twice. Batch jobs stay outside resumption, neither receiving nor sending tokens, and message threads are unavailable with or without the feature. What changes is the unit that replaces the organization and workspace in deciding who can use a token. Where that unit is the Google Cloud project, the platform is Claude Models on Google Cloud (Google managed). Where it is the AWS account, the platform is Amazon Bedrock, which doesn't offer the feature in AWS GovCloud.